**Choosing which Claude Code signals to export over OpenTelemetry**

A team that wants Claude Code metrics through a Prometheus exporter, with no event logs, picks an exporter for each signal. Prometheus is an option for metrics only, alongside console and OTLP output, and is selected in `OTEL_METRICS_EXPORTER`. Logs and events can go to the console or OTLP through `OTEL_LOGS_EXPORTER`. Setting either one to `none` turns its signal off, and several types can be listed with commas. Nothing is collected until the required switch, `CLAUDE_CODE_ENABLE_TELEMETRY`, is set to `1`.

```bash
export CLAUDE_CODE_ENABLE_TELEMETRY=1
export OTEL_METRICS_EXPORTER=prometheus
export OTEL_LOGS_EXPORTER=none
```